`org_claude_code_managed_settings_mode_updated` is the Claude Compliance API activity for a change in how an organization's Claude Code managed settings are served. The serving mode has two arrangements: a single settings document for the whole organization, or group-based profiles. This activity records a switch between those two. It is returned by `GET /v1/compliance/activities` as an `OrgClaudeCodeManagedSettingsModeUpdated` object.